**`starting_date` and rollup mode**

`starting_date` marks the inclusive start of a date range on the Claude API's Get Skill Usage endpoint, which is open to Claude Enterprise organizations using a key with the `read:analytics` scope. It takes a UTC date in YYYY-MM-DD format, no earlier than 2026-01-01. Sending it enables rollup mode: the response holds one row per entity aggregated over the whole range. It cannot be combined with `date`, the single-day parameter.

```http
GET /v1/organizations/analytics/skills?starting_date=2026-03-01
```